Priya runs a zebrafish lab. For months she has picked up AI tips from hallway conversations and forwarded threads, and the scraps have never added up to a method. She wants something organized that she can finish in an afternoon.

AI Fluency for Scientists (beta), a course on Claude Academy, fits that goal. It is a structured program that teaches scientists how to approach their work in an AI-fluent way. The course has 40 lessons and takes about 3 hours in total, so Priya can block out one free afternoon or spread the lessons across a week.

One limit matters if she hoped to list a credential on her lab page: the course offers no completion badge. It is also labeled beta.